**Comparison: legacy memory and chat search in Claude**

Legacy memory from chats and chat search both bring earlier conversations into a new one, and they do it in different ways. A small number of Team and Enterprise organizations still use legacy memory. Their members see Memory in Settings > Capabilities, while Settings > Memory indicates the new memory experience.

| | Legacy memory | Chat search |
|---|---|---|
| Trigger | Automatic summarizing of conversations | A request such as "Can you find our conversation about [subject]?" |
| Mechanism | A synthesis of key insights, updated every 24 hours | Retrieval-Augmented Generation (RAG), shown as a tool call |
| Outside projects | The synthesis excludes project chats and gives context to every new standalone conversation | Covers all chats outside projects |
| Inside a project | A separate memory space and dedicated project summary | Limited to the chats in that specific project |
| Platforms | Web, Claude Desktop, Claude Mobile | Web, Claude Desktop, Claude Mobile |

Legacy memory is not currently available for Cowork. Each project's memory and summary are kept apart from other projects and from non-project chats.

Chat search requires a paid plan: Pro, Max, Ultra, Team or Enterprise. It is on by default once rolled out to an account. It never pulls from incognito chats, the temporary conversations that aren't saved to chat history. It also isn't possible in an Enterprise organization that uses customer-managed encryption keys, since conversation content is encrypted there.